# Claude Desktop updates and standard accounts on macOS

In a third-party (3P) deployment of Claude Desktop, many people work from standard macOS accounts, which lack administrator rights. Whether an automatic update installs quietly for them depends on how the app reached the Mac, who shares the machine, and where its configuration comes from.

The quiet case is a Mac where the `.pkg` of Claude Desktop 7.37095.0 or later was installed. There, a standard user receives automatic updates without an administrator prompt. In three situations macOS asks, or can ask, for an administrator's name and password before an update installs.

The first is the origin of the install. An app that came from a `.pkg` older than 7.37095.0, or that sits in `/Applications` from the `.dmg`, triggers the prompt. Deploying the `.pkg` of version 7.37095.0 or later resolves it.

Shared use is the second. Once an update has installed for one standard user, macOS prompts the Mac's remaining standard users before the next update. If the update installed for an administrator, or an administrator typed their name and password into the prompt, every standard user is asked. On such a Mac, the prompt is avoided by stopping automatic updates and deploying each version yourself.

The third concerns Macs that get their configuration from a bootstrap server or the admin console. Until Claude Desktop has downloaded that configuration once for a particular user, macOS can prompt that user, for instance before their first sign-in.